**Deprecated, so is it already gone?**

*Someone on my team said extended thinking is deprecated. We call Claude Haiku 4.5 with `budget_tokens`. Does that still work, and where else does it?*

It still works there. Extended thinking, where `budget_tokens` fixes the thinking budget, is a deprecated setting meant for earlier Claude models on which adaptive thinking isn't available. These models support it:

- `claude-haiku-4-5-20251001`
- `claude-opus-4-5-20251101`
- `claude-sonnet-4-6`
- `claude-opus-4-6`
- `claude-mythos-preview`

A model without extended thinking rejects `thinking.type` `enabled` with a 400 `invalid_request_error`. When you move requests to such a model, the migration path is to replace `budget_tokens` with adaptive thinking and effort, set through `output_config.effort`.